**`mcp_servers` in Create Agent (Claude Managed Agents)**

`mcp_servers` is an optional array in the body of the Claude Managed Agents Create Agent request, `POST /v1/agents`, which is in beta and requires the `managed-agents-2026-04-01` beta header. It lists the MCP servers that the agent connects to. The array holds a maximum of 20 servers, and no two of them may share a name. Listing a server is not enough on its own: each one must also be referenced by an `mcp_toolset` in the request's `tools` array, and unreferenced servers are rejected.